# Worked example: a newsletter skill built from an Anthropic example

Priya writes a monthly department newsletter with Claude on claude.ai and keeps repeating the same corrections. She decides to capture them in a custom skill, a folder with a `SKILL.md` file that Claude loads when a request matches its description.

**Picking a model.** She browses Anthropic's skills repository at github.com/anthropics/skills, whose working skills are there to be read and copied. Her first candidate, `brand-guidelines`, is one `SKILL.md` with no scripts or reference files, which suits a pure style or formatting rule. She has past newsletters to use as samples, though, so `internal-comms` is closer: it adds an `examples/` folder of sample documents that `SKILL.md` tells Claude to consult.

**Copying the structure.** She keeps the folder layout and frontmatter and swaps in her own instructions rather than reusing the example's contents.

```
dept-newsletter/
├── SKILL.md
└── examples/
```

**Testing each edit.** Whenever she makes a significant change, she runs the skill on a real request, such as drafting this month's issue from her notes.

**Evaluating it.** At claude.ai/customize/skills/yours she checks that `skill-creator`, Anthropic's skill for writing and testing other skills, is turned on. Then she asks Claude to evaluate her skill. Because she is in chat, `skill-creator` goes through the test prompts one at a time and shows the results in the conversation. It does more in Cowork and Claude Code than it does in chat.